Claude on mobile can draft messages, create calendar invites or make plans using the user's location, according to an article Anthropic published about the Claude apps on November 20, 2025. Anthropic listed these abilities as part of its claim that Claude now meets users where they are working, on the grounds that a thinking partner is not useful if it is stuck in one place.